**Sketching the rewrite of a tree-survey summarizer**

A city parks developer has a tangled Python loop that turns tree-survey notes into pruning priorities. He wants the outline of its replacement before touching anything.

In Claude Managed Agents (beta, header `managed-agents-2026-04-01`), the replacement has three stages. First, define an agent, which holds the model and tools. Second, start a session for that agent in an existing environment. Third, stream the session's events while sending the task:

```python
agent = client.beta.agents.create(
    name="Tree Survey",
    model="claude-opus-5-6",
    tools=[{"type": "agent_toolset_20260401"}],
)

session = client.beta.sessions.create(
    agent={"type": "agent", "id": agent.id, "version": agent.version},
    environment_id=environment.id,
)

with client.beta.sessions.events.stream(session.id) as stream:
    client.beta.sessions.events.send(
        session.id,
        events=[{"type": "user.message", "content": [{"type": "text", "text": task}]}],
    )
    for event in stream:
        if event.type == "session.status_idle":
            break
```

The final check replaces his own decision about when the work is done. On Amazon Bedrock, parts of this migration do not apply as written.